**Q: Once my supplier choice is recorded in Claude for Manufacturing, I assume the PO is raised and the winner is told?**

Neither happens. A selection record in the `supplier-quote-request` skill covers the buyer's decision and nothing else. It is not a purchase order, so nothing is written to the ERP. It is also not an award notice: nothing goes to any supplier until the buyer sends a drafted one. The record stays fixed when new bids arrive, too. A restated or late bid that comes in after the decision is shown to the buyer, and the record is not changed unless the buyer decides again.